A newly hired analyst on a wealth manager's client review desk has been handed an onboarding record whose details are already sorted into fields. Her manager wants three answers: how risky the client is, which of the firm's rules the record met or failed, and whether anything should go to someone senior.

The `kyc-rules` skill, part of the Operations plugin in the Claude marketplace, produces those answers. It applies the firm's KYC/AML (know your customer / anti-money laundering) rules grid to a parsed onboarding record. The skill assigns a risk rating, lists every rule outcome with the rule cited, and flags what is missing or escalation-worthy. Because each outcome names its rule, the analyst can show her manager which rule produced it.

Order matters here. `kyc-rules` is meant to be used after `kyc-doc-parse`, the plugin's skill that parses an onboarding packet into structured KYC fields.